Cost per task, compared across effort levels and across Claude models, is the figure a team wants when it weighs one setup against another on the Claude API. Those comparisons are published alongside measured cost levers, cache and batch savings, budget controls and multi-model guidance. The Claude Platform page that holds them is Cost Optimization. Its slug does not match its title: the address is `https://platform.claude.com/docs/en/about-claude/models/optimizing-for-cost-and-intelligence.md`.